Nadia is filling in the webhook form of a monitoring product, which makes her type each HTTP header by hand. Her company's other integrations pin the API version `2023-06-01`, and she worries that it is too old for starting a saved Claude Code job.

For the experimental Claude Code routine fire endpoint, which starts a run of a routine saved in Claude Code on the web, two headers are required. `Authorization` carries `Bearer <token>` with the per-routine token, and `anthropic-version` carries the API version. The endpoint accepts every version from `2023-06-01` on, such as `2026-10-21`, and behaves the same in each, so her pinned value works. `Content-Type: application/json` is needed only when the request has a body. If Nadia's webhook sends the alert text, she adds it; with no body, she can leave it out.